**Two uses of `"default_config": { "enabled": false }`**

`"default_config": { "enabled": false }` on an `mcp_toolset`, combined with tools enabled by name in `configs`, suits two situations in Claude Managed Agents (beta). One is a Model Context Protocol server with a large catalog of tools, of which the agent needs only a few. The other is a server whose operator adds tools over time, when you want each addition to stay off until you have reviewed it.